**Moving cache breakpoints by hand every chat turn is tedious. Can the Messages API do it?**

Yes, with automatic caching, launched on February 19, 2026 on the Claude API and Microsoft Foundry. Add a single `cache_control` field to the request body. The system then caches the last cacheable block and shifts the cache point forward as the conversation grows, so you have no breakpoints to manage manually.

You can keep any block-level cache control you already have, meaning cache settings placed on individual blocks. Automatic caching works alongside it, which leaves block-level control available for fine-grained optimization.